**Q: Am I right that the code-modernization preflight asks its opening questions in two pop-ups instead of typing them in chat?**

You are. The `modernize-preflight` command tells Claude to ask its five Check 0 questions through AskUserQuestion, a pop-up tool, and never in chat text. That tool accepts at most four questions per call, so questions 1–4 go in one call and question 5 in a second.

Each question carries its own options, one of them "Don't know", and you can type an answer instead of picking one. Claude is told not to print the questions in its reply and not to answer them itself. The other checks run while the pop-up is open, since none of them needs your answers.